**One of our exports has bare timestamps and nobody knows the timezone. That halts Claude for Manufacturing onboarding, right?**

It doesn't halt onboarding. The plugin calls a source with bare timestamps, carrying no offset or zone suffix, "naive." A naive source with no declared timezone is effectively blocking downstream, but not during setup, so the `onboarding` skill completes. The consequence arrives later: under the plugin's shared `absent-is-not-zero.md` rule, any skill asked to correlate that source is told to refuse and report the alignment gap instead of producing a correlation nobody can trust. A naive source whose zone has been declared is workable, so finding out which timezone that export records in removes the gap.